A children's librarian is planning a summer reading site and has no illustrator. Reading through what an app-building plugin offers Claude, he wants to know whether it has anything beyond tools for files, databases and publishing, and in particular anything to do with pictures.

Floot, the Claude marketplace plugin for building and hosting websites and mobile apps, has five more entries in its list of tools, the operations it makes available to Claude:

```
fetch
generate_image
get_current_context
get_guide
get_guides
```

The entry that bears on his question is `generate_image`, whose name refers to image generation. `get_guide` and `get_guides` are two separate tools, one singular and one plural, and `fetch` and `get_current_context` complete the group. They appear in the same Floot tool list as `edit_file`, `execute_sql` and `publish_app`.